# Review Comments: Adding One-Hour Prompt Caching to a Claude API Batch Script

A teammate's shell script sends many questions about one long style guide to `claude-opus-5-6` through the Claude Messages API. The goal is prompt caching with a one-hour TTL (time to live). The submitted request body read:

```json
{
  "model": "claude-opus-5-6",
  "max_tokens": 16000,
  "system": [{"type": "text", "text": "<large style guide...>"}],
  "messages": [{"role": "user", "content": [
    {"type": "text", "text": "How are headings capitalized?", "cache_control": {"type": "ephemeral"}}
  ]}]
}
```

**Comment 1: move the marker.** `cache_control` goes on the last block of the stable prefix, the part of the prompt that repeats unchanged. The question differs on every call, so the prefix ends with the style guide. Sending `system` as an array of text blocks was right, and the marker belongs on that block.

**Comment 2: ask for the hour.** A one-hour TTL is requested by adding `"ttl": "1h"` beside `"type": "ephemeral"`.

The corrected fields:

```json
"system": [
  {"type": "text", "text": "<large style guide...>", "cache_control": {"type": "ephemeral", "ttl": "1h"}}
],
"messages": [{"role": "user", "content": "How are headings capitalized?"}]
```

**Comment 3: confirm the hits.** The response reports caching in `usage.cache_creation_input_tokens` and `usage.cache_read_input_tokens`. Capture the curl output in a `response` variable and read both fields with `jq`, since `grep` or `sed` parsing breaks on quotes, escapes and multi-line JSON content.

```bash
echo "$response" | jq -r '.usage.cache_creation_input_tokens'
echo "$response" | jq -r '.usage.cache_read_input_tokens'
```